**Annotated transcript: three requests from a time-aware Claude agent**

The outline below follows one agent on the Claude API through its first three requests. It uses two prompt changes that Anthropic measured together with Claude Opus 5.5: a sentence that asks for speed, and a clock that reports elapsed whole seconds. The layout is schematic, and the task and times are made up.

```text
REQUEST 1
user, text block 1:
  Compare the three battery chemistries listed below. ...

  Time matters here: do not spend time that can be avoided, and the earlier a correct result is obtained, the better.
user, text block 2:
  [elapsed 0s]

REQUEST 2 (request 1's messages unchanged, then the agent's tool call)
user, last tool result:
  ...search output...

  [elapsed 41s]

REQUEST 3 (both earlier clocks still present)
user, last tool result:
  ...fetched page...

  [elapsed 97s]
```

**Request 1.** The sentence closes the task in the first `user` message, separated by a blank line. The clock follows the task in a text block of its own.

**Request 2.** The newest `user` message carries tool results, so the clock goes at the end of the last tool result's text, after a blank line.

**Request 3.** Nothing earlier was edited: `[elapsed 0s]` and `[elapsed 41s]` remain, and the system prompt is the same. The cached prefix therefore still matches.

Anthropic's cost figures for this technique rely on that match. They assume a cache breakpoint at the end of each request and the 5-minute cache lifetime. Under that billing, request 1 writes its whole prompt, while requests 2 and 3 read the previous prompt from the cache and write only the rest. A request that starts more than 5 minutes after the one before it writes its whole prompt again. The figures count model tokens only, at Claude Opus 5.5 list prices.